**Reading, changing or removing a single memory in Rust**

One path serves every operation on an individual memory in a memory store: `/v1/memory_stores/{memory_store_id}/memories/{memory_id}`. The HTTP verb decides what happens. A `GET` reads the memory and a `POST` changes it, each yielding `BetaManagedAgentsMemory`, while a `DELETE` removes it and yields `BetaManagedAgentsDeletedMemory`. In the Anthropic Rust SDK these requests correspond, in order, to the beta methods `retrieve(MemoryRetrieveParams)`, `update(MemoryUpdateParams)` and `delete(MemoryDeleteParams)` on `client.beta().memory_stores().memories()`.

```rust
// target is a MemoryDeleteParams
client.beta().memory_stores().memories().delete(target).await
// returns BetaManagedAgentsDeletedMemory
```